Set Workspace Rate Limits is an endpoint in the beta organization part of the Claude API. It sets or clears rate-limit overrides for one rate-limit group in a workspace. An override is a workspace-level value for a particular limiter type. Each call addresses a single workspace and a single group, both identified in the path:

```
POST /v1/organizations/workspaces/{workspace_id}/rate_limits/{rate_limit_id}
```